"Parent organization" is the Claude Enterprise term for the organization that sits above others. A Claude Enterprise organization normally has one, and a single parent can hold several organizations, known as linked organizations. The structure matters for Enterprise Admin API keys in two ways. Groups are owned by the parent and shared by its linked organizations, and a few kinds of scope can act beyond the one organization where the key was created.